In a birdwatching app, Claude browses regional sighting boards. The developer's Python code prepends `https://` to anything lacking it, so a request to go `"back"` tries to load `https://back`.

The `navigate` handler for the Claude API's browser use tool works in a set order. Accept the history keywords `"back"`, `"forward"` and `"reload"`. Treat a URL without a scheme as `https://`. Then parse the URL and refuse any scheme other than `http` or `https` with an error result. Check the scheme with a URL parser rather than a string prefix.

```python
from urllib.parse import urlparse

def resolve_navigate(url):
    if url in ("back", "forward", "reload"):
        return url
    if not urlparse(url).scheme:
        url = "https://" + url
    if urlparse(url).scheme not in ("http", "https"):
        raise ValueError("Only http and https URLs are allowed")
    return url
```

The caller turns that exception into a `tool_result` with `is_error: true`.